**Q: Is there a ceiling on skills per agent in Claude Managed Agents? I'm generating the list from a script, and it's at 620 entries.**

Yes, the ceiling is 500, so a list of 620 is over it. Skills are attached through `skills`, a top-level array on the agent object that you create with `POST /v1/agents`. Its entries are skill references, and one agent can hold at most 500 of them.

Your script needs to drop at least 120 entries for this agent. Adding a length check before the request will catch the problem the next time the list grows. The field is optional, too: an agent that needs no skills can leave `skills` out entirely, because `name` and `model` are the only required fields.